Claude Security, Anthropic's codebase vulnerability scanner, is enabled by Enterprise admins in the admin console. Users then go to claude.ai/security and select a repository to scan with Claude Mythos 5. As described on August 21, 2026, each finding is returned with a CWE (Common Weakness Enumeration) category, confidence and severity ratings, and a suggested fix.